Some tasks feel "safe" to give to AI and others feel risky, often before a person can say why. An AI may also do something good or bad that had no obvious explanation when it happened. Learners are prompted to consider both experiences, using their own list of AI tasks for the first, in the lesson reflection of the intro to AI Capabilities and Limitations, a Claude Academy course.